`xhigh` sits one step above the default `high` effort level on Claude Fable 5.2, where effort is the parameter that controls thinking depth. It is meant for the hardest long-running coding and agentic work, and the step up should follow a gain that you have measured on that work. The top level, `max`, is narrower still: keep it for measuring how far Claude Fable 5.2 can go and for the rare task in which time and tokens don't matter.